"Bring what you can" is an option for moving a personal Claude account (Free, Pro, Max or Ultra) into a Team or Enterprise organization on the same email address. As the name suggests, it does not move everything. Custom skills, Claude Docs and connected apps are examples of what stays behind. This matters because the personal account closes afterward and will be deleted, per Anthropic's data retention practices. The alternative option, "Start fresh," moves nothing at all.